`lib/zoom_video_sdk/` is the directory for SDK and Qt5 libraries in the project layout that the Zoom plugin's `video-sdk/linux` skill gives for the Zoom Video SDK on Linux. It holds the main SDK library from the SDK tarball, a required library, an audio codec, a host binary and five Qt5 libraries: Core, Gui, Network, Qml and Quick.

```
lib/zoom_video_sdk/
    libvideosdk.so   # Main SDK (from SDK tarball)
    libcml.so        # Required
    libmpg123.so     # Audio codec
    cpthost          # Host binary
    libQt5Core.so.5
    libQt5Gui.so.5
    libQt5Network.so.5
    libQt5Qml.so.5
    libQt5Quick.so.5
```